A student teacher placed in a fourth-grade room must adapt an informational-text lesson for the group reading below grade level. His mentor has shared no scores, and he cannot decide whether to start with sounding out words, reading smoothly or word meanings.

The ELA reference of Anthropic's `k12-lesson-differentiation` skill sets an order for grades 3–5 when there is no formative data. The default below-level profile is a fluency ceiling, which it defines as adequate decoding accuracy with low automaticity. Because of that profile, Claude is told to prioritize fluency-supporting structures, namely read-aloud permission and partner or echo reading, alongside comprehension scaffolds. Vocabulary pre-teaching is the second lever. The profile is only a default, and for K–5 the skill tells Claude to ask afterward for reading data to confirm it.